An expiry date that has passed, or a requirement that a self-supplied certificate doesn't meet, is enough for Anthropic to reject what the proxy of a Claude Enterprise MCP tunnel presents. The first situation arises when the server certificate expired or wasn't renewed. The second applies only when you provide your own server certificate, and the remedy is to check it and renew it with one that passes. Both show up as `tls handshake failed` logged for each request, unlike the single expected line during a reconnect.